# Design note: credentials for billing linked customers

**Scope.** Our product uses Linked billing, a beta feature of Claude Platform OAuth on the Claude API, so that customers can pay for Claude usage through their own Claude organizations. This note records which credentials our back end can use to bill them.

**The rule.** Only our app's operator service account can bill linked customers. It is a non-human account in our Claude organization, and our back end sends customers' Claude API requests as that account.

**Option A: send as the operator service account.** Each request for a linked customer states which customer it is for by naming their user profile, the record in our organization that stands for them, in the `anthropic-user-profile-id` header. The request body then decides whether we pay or the customer pays.

**Option B: send with the customer's own OAuth access token.** Such a token counts as the operator service account, so it satisfies the rule above. Its reach is limited to its owner: a request sent with Acme's token can bill Acme and cannot bill any other customer.

**Connection state.** Customer billing depends on the connection between the customer's organization and their user profile, and that connection can end from either side. The customer can unlink our app. On our side, an Admin can unlink the customer in the Claude Console, or the back end can end the connection through the API. Since Anthropic does not inform us when a customer unlinks, the back end has to check for itself whether each customer is still linked.